Before an engineer starts connecting Kubernetes pods to the Claude API, their permissions in the Claude Console need a check. Being able to create only some of the required resources in the Anthropic organization is not enough, because the setup depends on three of them together: a service account, a federation rule and a federation issuer. That set of resources is what Workload Identity Federation (WIF) requires on the Anthropic side for a Kubernetes workload.